Halfway through a long translation job, a localization manager realizes her agent should have been given the team's saved glossary notes. Can she hand them over to the run already in progress?

Not in Claude Managed Agents. A memory store, the collection of text documents that persists across sessions, can be attached only at session creation, so she needs to include it when she creates the next session. It goes into the session's `resources[]` array:

```json
{
  "type": "memory_store",
  "memory_store_id": "memstore_…",
  "access": "read_only",
  "instructions": "Approved glossary terms for translation work."
}
```

The `access` field is either `read_write`, which is the default, or `read_only`. She sets `read_only` explicitly here because leaving it out would let the agent write to the glossary. The `instructions` text is limited to 4096 characters.